Three of the Claude certification goals that Anthropic reported on July 23, 2026 carried deadlines: more than 3,000 certifications by the end of 2026 (Persistent), a whole engineering team of 8,000 before 2027 (Ascendion), and 10,000 front-line delivery experts within 18 months (Wipro). Other goals were stated by size. A target of 2,000 certified practitioners belonged to Fractal, and a practice growing toward 5,000 certified architects to Globant. More than 10,000 Claude-certified architects, 250 of them specialized forward-deployed engineers, was the figure for EPAM.